`detectSignals` is a function in the example `zoom-general` router of the partner-built Zoom plugin in anthropics/knowledge-work-plugins. It lowercases the raw query and returns 19 boolean signals, each one true when the query contains any phrase from that signal's keyword list. The substring test is done by a small helper named `hasAny`. The lists for `mcp`, `webhooks` and `oauth` show the pattern.

```ts
const hasAny = (q: string, words: string[]): boolean => words.some((w) => q.includes(w));

mcp: hasAny(q, ['zoom mcp', 'mcp server', 'agentic retrieval', 'tools/list', 'tools/call', 'semantic meeting search']),
webhooks: hasAny(q, ['webhook', 'x-zm-signature', 'event subscription', 'crc']),
oauth: hasAny(q, ['oauth', 'pkce', 'authorization code', 'account_credentials', 'token refresh']),
```